**Q: Claude is offered to customers through our platform. Do I have paperwork to sign before switching them to Claude Opus 5.6 under Legacy ZDR, or is a thumbs-up from Anthropic enough?**

Usually you need both. As a platform that offers Claude to its own customers, you first ask your account team to confirm that you're eligible to use Claude Opus 5.6 under Legacy ZDR (legacy zero data retention). You must also accept the Platform Zero Data Retention terms.

Two exceptions can remove the second step. You skip it if terms you signed earlier already cover Claude Opus 5.6. And if your account team confirms that you have only non-promptable offerings, you don't need the Platform Zero Data Retention terms for those offerings. Check which of your end customers are eligible as well.